# Troubleshooting: Claude Code forgets sign-in or setup in a dev container

**Symptom: a sign-in prompt after every rebuild.**
This is the default behavior of a dev container, the Docker-based environment defined by `devcontainer.json`. A rebuild throws away the home directory, which holds `~/.claude` with Claude Code's authentication token, user settings and session history. Mount a named volume at `~/.claude` and point `CLAUDE_CONFIG_DIR` at that same path.

**Symptom: the volume is mounted, yet first-launch setup repeats after each rebuild.**
Look at `containerEnv` in `devcontainer.json` and confirm that it sets `CLAUDE_CONFIG_DIR` to the volume's mount path. Claude Code keeps account details, personal MCP servers and per-project trust in `~/.claude.json`, a file that sits outside the `~/.claude` directory. Without the variable, that file remains in the home directory and is lost on rebuild, and so is its record that setup was completed. For a volume mounted at `/home/node/.claude`:

```json
"containerEnv": {
  "CLAUDE_CONFIG_DIR": "/home/node/.claude"
}
```

**Symptom: in GitHub Codespaces, state survives a restart but vanishes after a rebuild.**
The `~/.claude` directory persists when a codespace is stopped and started, and it is cleared when the container is rebuilt. The fix is the same pairing of a named volume and `CLAUDE_CONFIG_DIR`.

**Symptom: each new codespace asks for authentication.**
To carry authentication across codespaces, save a credential as a Codespaces secret. Either `ANTHROPIC_API_KEY` or `CLAUDE_CODE_OAUTH_TOKEN` works; the latter comes from running `claude setup-token`. Codespaces automatically exposes secrets inside the container as environment variables.